A November 2026 sign-in recorded for a parent organization has no duplicate entry in the member's linked organizations. December 2026 is the boundary: anything that happened before that month was never duplicated per organization, and the Compliance API Activity Feed does not create the entries after the fact. The missing entries are the feed's copies, which cover sign-ins, sign-outs, and some setting changes.